A systems administrator at a university genomics core gets a request from several labs for an AI research tool. Their datasets are large and the heavy jobs run on the department's cluster, so she wants to know where the tool is installed and whether it can use the machines they already have.

Claude Science runs as a local app on macOS and Linux, next to the lab's data and compute. It dispatches work to SSH, SLURM or cloud compute. SSH is remote login to another machine, and SLURM is a job scheduler used on computing clusters. A researcher can therefore run Claude Science on a Mac or a Linux workstation and have it send work to a server reached over SSH, to a SLURM cluster or to the cloud. Anthropic's Claude Science product guide lists macOS and Linux as the app's operating systems.